On Container Apps, App Service and Functions, a workload that needs an Entra token to exchange for Claude API access has no route to the Azure Instance Metadata Service (IMDS). With a managed identity attached, the platform supplies a local token URL and a header value through the environment. The workload calls that URL with `api-version=2019-08-01` and passes the value in the `X-IDENTITY-HEADER` request header. The URL is in `IDENTITY_ENDPOINT`, and the header value is in `IDENTITY_HEADER`.